**Migrating to the MCP Apps SDK from the OpenAI Apps SDK**

The MCP Apps migration reference describes how to move an existing app built on the OpenAI Apps SDK to the MCP Apps SDK, which builds interactive UI that an MCP server renders in Claude conversations. You can follow the reference yourself, or let the MCP Apps skills do the migration in an AI coding agent. For the second route, ask the agent to "Migrate from OpenAI Apps SDK" or "Convert my OpenAI App to an MCP App".